The **Bundles** tab is the starting point for connecting Claude Tag through the Atlassian gateway, the route for API tokens with scopes. Go to **Organization settings > Claude Tag > Bundles**, click **Add**, enter a name such as `Atlassian gateway`, and click **Create**. The bundle's page opens. Under **What's in it**, click **Add**, select **Connector**, and then select **Custom connector** to reach the form for the gateway's settings.